**Comparing two ways to scope a plugin and connector inventory**

A nightly job lists a Claude Enterprise organization's plugins, connectors, and groups, and changes nothing. An Enterprise Admin API key can be scoped for it in two ways.

**Option A: one read scope per API**

```text
read:plugins
read:connectors
read:rbac_groups
```

`read:plugins` reads plugins and their settings and downloads plugin files. `read:connectors`, from the beta Connectors API, returns connectors, what each custom role allows on them, members' connector requests, and blocks. `read:rbac_groups` reads groups and their members.

**Option B: a Compliance API scope**

```text
read:compliance_org_data
```

This scope may call every Plugins API `GET` endpoint and, in beta, every Connectors API `GET` endpoint. It also reads effective settings, security posture, and organization metadata: names, types, roles, and groups. It functions only while the Compliance API is on.

**Choosing.** Option B is unavailable when the Compliance API is off. It suits a job that also wants effective settings or security posture. Option A names group members directly in what `read:rbac_groups` returns.

**If the job later makes changes,** neither option is enough. Approving or denying connector requests and setting or removing blocks takes `write:connector_requests`. Uploading plugins and versions, choosing the served version, changing installation settings, or deleting plugins (personal ones included) takes `write:plugins`. Creating, renaming, or deleting groups and editing their membership takes `write:rbac_groups`.